Benedikt writes automated tests for an agent built on the Claude Agent SDK. One test asserts that the startup tool list contains tools from all four MCP (Model Context Protocol) servers, and it fails intermittently with one server's tools missing.

The timing of the init message explains it. Claude Code emits this `system` message after the first-turn connection wait for servers passed in `options.mcpServers`. Its `tools` array lists the `mcp__` tools of each server that has connected by then, plus the tools of servers with a cached tool list. Tools of any other server that hasn't connected are absent.

An absent tool therefore doesn't prove that the server is misconfigured. The init message also reports each server's status, and a server still connecting shows `pending` and continues in the background. Benedikt's test should read that status alongside the tool list.